When describing an end customer in a Claude API user profile, you have two ways to handle the name and one way to handle the email address. The real-world name, or for a company its legal name where known, goes in `name`. A name that can't be shared is left out, and a hash of it goes in `external_user_details.name_hash`. No field exists for a raw email address, so the value to send is a hash in `external_user_details.email_hash`.